Last month a subtitle translation studio linked one Claude workspace to its Amazon S3 bucket by clicking through the Claude Console. Now a developer is copying that result into a script and has listed only the storage setting. The Console did a second thing on save.

Enterprise Frontier Safeguards (EFS, in beta) needs Anthropic Human Review to be off, and your own team then reviews the workspace's Safety Cases. Saving a workspace with a customer-owned bucket in the Console turns Human Review off, which can take up to 2 hours. An attach through the Admin API doesn't do that by itself. The workspace update therefore has to set `inference_data_privacy.human_review` to type `disabled` as well, as in this Python argument:

```python
inference_data_privacy={
    "safeguards_storage": {
        "type": "external",
        "external_storage_id": "estrg_01SDCCSbTxrXDpWc1phhtcfK",
    },
    "human_review": {"type": "disabled"},
},
```